**The four `elicitation_*` matchers for Claude Code `Notification` hooks**

Claude Code offers four `Notification` hook matchers for MCP elicitation, in which an MCP server asks something of the user:

- `elicitation_dialog`: an MCP server opens an elicitation form and you haven't typed for about six seconds.
- `elicitation_url_dialog`: an MCP server asks you to open a browser URL and you haven't typed for about six seconds.
- `elicitation_complete`: an MCP server reports that a URL-mode elicitation is complete.
- `elicitation_response`: an elicitation response is sent back to the server.

Put the chosen value in the hook's `matcher` field.